Theo, a student learning Claude Code, had three small frustrations. He scrolled through a long settings list to find one option, he couldn't tell which updates were available, and he wanted to see his activity for the past week alone.

Claude Code 2.1.6 (January 13, 2026) added something for each. The `/config` command gained search functionality for quickly filtering settings. The `/doctor` command gained an Updates section showing the auto-update channel and the available npm versions (stable/latest). The `/stats` command gained date range filtering: pressing `r` cycled between Last 7 days, Last 30 days, and All time.

```text
/config
/doctor
/stats
```

For his weekly view, Theo ran `/stats` and pressed `r` until Last 7 days was selected.